**What `/design` is for**

The Claude Code `/design` command is meant for mockups: a UI, a screen flow, a landing page, or a poster that you want drawn rather than built as a page. Run it with a brief, and Claude publishes the result as a Claude Design artifact, a canvas of artboards on claude.ai. It needs Claude Code v2.1.265 or later, a session where artifacts are available, and on Team and Enterprise plans the template turned on for your organization.